**Letting sales and content leads edit an agent's prompt**

So that anyone could test a tweak before customers saw it, Anthropic's team sent changes to a staging agent first. Sales and content leads used the Console to review and edit the system prompt themselves, and the code stayed under engineering's ownership. Getting to that point was quick: Carl Johnson of Anthropic wrote on September 30, 2026 that a single engineer needed just a few weeks for the first build. The project was Anthropic's buying agent, and the platform was Claude Managed Agents.